Debugging a theatre stage-management assistant, a developer spots a Claude API response header that seems to explain why earlier reasoning was discarded. It looks convenient, so she sketches a metrics job that reads only that header.

She has found the diagnosis header of preserved thinking, the feature that checks whether the conversation before a replayed `thinking` block is unchanged. That header is best-effort and unpublished. A drop with no header is still a drop, so her job would miss every case where the header did not arrive.

The contract is the `input_transformations` field in the response body, and her metrics should read it on each response. She also needs to send the `thinking-binding-controls-2026-08-01` beta: without it the response has no `input_transformations`, drops are silent, and the silence is no evidence of a clean history.